**Code review: polling eligibility list versions on Claude Platform on AWS**

The submitted shell script calls the beta endpoint `GET /v1/user_profiles/eligibility_lists`, which lists versions of an eligibility list, newest first, for platforms that Anthropic has approved. Its goal is to detect a new version.

```bash
curl -G https://aws-external-anthropic.$AWS_REGION.api.aws/v1/user_profiles/eligibility_lists \
    -H 'anthropic-version: 2026-10-21' \
    -H 'anthropic-beta: platform-efs-attestation-2026-11-05' \
    --aws-sigv4 "aws:amz:$AWS_REGION:aws-external-anthropic" \
    --user "$AWS_ACCESS_KEY_ID:$AWS_SECRET_ACCESS_KEY" \
    -H "x-amz-security-token: $AWS_SESSION_TOKEN" \
    -H "anthropic-workspace-id: $ANTHROPIC_AWS_WORKSPACE_ID" \
    -d 'policy=efs_edc_20261119' \
    -d 'limit=5000'
```

**Authentication: approved.** The regional host, the SigV4 signing options, the `x-amz-security-token` header, the `anthropic-workspace-id` header and the version and beta headers all match the form for Claude Platform on AWS.

**`limit=5000`: change required.** The `limit` parameter caps how many versions a response holds, and its range is 1 to 1000. Dropping it would fall back to the default of 20.

**Detecting a change: simplify.** The script does not need the history at all. Send `limit=1`, then compare the `id` of the one returned version with the `id` of the version the platform already holds. Each version of a list gets a new `id`, so a mismatch shows that the newest version has changed.

**If the full history is wanted later.** A large `limit` is no substitute for paging. Omit `page` on the first call, copy each response's `next_page` cursor into `page` on the next call, and end the loop when `next_page` is `null`.